A client that prefixes every Admin API sensitive action with `https://api.anthropic.com/v1/organizations` and sends an `org:admin` access token handles all but one of them. Sensitive actions are the Claude Console organization requests that can alter access, weaken protections or move data. The odd one out configures encryption keys or buckets for a single user profile on Claude Models on Google Cloud (Google managed), and it calls for a token scoped `user:developer` or `workspace:developer`. Its path sits outside the organizations prefix:

```
POST /v1/user_profiles/{user_profile_id}/providers/google/data_controls
```